A bookkeeper at a small software studio has a supplier bill still marked unpaid in Xero, although the company paid it in crypto last week and the payment already appears in its blockchain ledger. She wants the two records tied together so the bill is closed.

The `tres-invoice-bill-matching` skill, part of the TRES Finance plugin for Claude Code, is built for this job. It matches transactions in the TRES ledger to invoices and bills (accounts receivable and accounts payable, AR and AP) held in an ERP, the company's connected accounting system. She can close the open bill against the blockchain transaction, then choose whether to push the matched entry to the ERP; that sync is optional. The supported ERPs are Xero, QuickBooks Online and NetSuite.